A bioprocess scientist converts an export from an older instrument and notices that several expected values are absent. He wants a number that tells his team how much of the expected record came through.

Gaps like this are a known issue with the Allotrope Simple Model (ASM), the JSON-based standard for laboratory instrument data, because not all instrument exports contain all ASM fields. The ASM schema overview in the instrument-data-to-allotrope skill of Anthropic's bio-research plugin says to report completeness and gives this example:

```python
def report_completeness(asm, expected_fields):
    found = set(extract_all_fields(asm))
    missing = expected_fields - found
    return len(found) / len(expected_fields) * 100
```

The function gathers the fields present in the ASM document into the set `found`, subtracts them from `expected_fields` to get `missing`, and returns the count of found fields divided by the count of expected fields, times 100. That percentage is the figure he reports.